# Which connection keys go with which cloud in Claude Desktop on 3P

Claude Desktop on 3P groups its managed-configuration keys by provider. This guide matches three common situations to string keys from the right group.

**You run inference on Bedrock and already manage AWS named profiles.** Set `inferenceBedrockProfile` ("AWS profile name", since 1.2581.0) to the profile that should supply inference credentials.

**You use Claude Platform on AWS.** Its keys have been available since 19.9903.0:

| Key | Name in the app | Value |
| - | - | - |
| `inferenceAnthropicAwsRegion` | Workspace region | AWS region the workspace belongs to |
| `inferenceAnthropicAwsWorkspaceId` | Workspace ID | Workspace that usage is billed to |
| `inferenceAnthropicAwsApiKey` | AWS API key | Key generated in the AWS Console, under Claude Platform on AWS |

The workspace ID is listed in the AWS Console under Claude Platform on AWS > Workspaces. Two limits apply to the API key: a key from the Claude Console does not work in this field, and the setting is not available in the Admin Console.

**Your Claude models are on Vertex AI.** Both relevant keys date from 1.2581.0. `inferenceVertexProjectId` ("GCP project ID") identifies the Google Cloud project used for Vertex AI inference, and `inferenceVertexRegion` ("GCP region") gives the GCP region where your Vertex AI Claude models are deployed.

Of these keys, the profile name, workspace ID and project ID are consent required. Delivered by a bootstrap server, they apply only once the user approves them, unless machine-scoped device management set that server's address. `trustBootstrapDelivery` overrides that default.